Office apps re-read sideloaded add-in entries only at launch, so deleting a manifest file or registry value has no effect while Excel, Word or PowerPoint is running, even in the background. The apps should be closed before the clear and reopened after it, once `pkill -f "Microsoft Excel"` (macOS) or Task Manager (Windows) has confirmed that no process remains. Staleness that survives the restart points to the service-side cache, which calls for waiting or a fresh `<Id>`. Anthropic's claude-for-msft-365-install plugin sets out this procedure for Claude for Office in its `debug` command.